**Five mistaken assumptions about Managed Agents session budgets**

A session budget caps what a Claude Managed Agents session spends, measured as list cost (consumption at public list rates). The following beliefs about it are wrong.

*"I can add a cap once a session starts to look expensive."* A session created without a budget rejects a later attempt to add one with a 400 error. Only a session that was budgeted at creation can have its cap changed or removed, and that is allowed at any time.

*"Our discount makes the budget last longer."* The comparison uses the list-price total and ignores contracted prices. With negotiated discounts the session pauses at the same point, and the bill might come in under the cap.

*"Sessions started by a deployment can't be capped."* Deployments take the same `budget` and apply it to every session they start.

*"With async tools, cost freezes at the cap."* In those sessions the platform does check the cap before each tool call and blocks new calls after it is reached. Open work, including a call you allow at the cap, can still raise list cost until it finishes.

*"The feature is generally available, and sessions leave nothing behind."* Budgets are in beta on all three supported platforms: the Claude API, Claude Platform on AWS, and Claude Models on Google Cloud (Anthropic managed). Sessions hold state, and transcripts remain until you delete them. Managed Agents is not eligible for ZDR (zero data retention), with one exception for self-hosted Managed Agents under Legacy ZDR.